Agent Skills, which give Claude task instructions through a `SKILL.md` file, work best when they are concise, well-structured and tested with real usage. These three traits serve two goals. One is discovery, meaning that Claude finds the Skill. The other is effective use, meaning that Claude applies the Skill successfully. An author reviewing a draft can check it against each trait: whether any text can be cut, whether the content is organized clearly, and whether the Skill has been tried on real requests.